**Q: So a streamed Claude reply started arriving in my PHP worker, then just went quiet halfway, and the worker sat there well past the timeout I'd configured. What am I missing?**

You're missing a second Guzzle setting. On `createStream()` in the Claude API PHP SDK, the timeout covers only the wait for the response to start. After that, it no longer protects you. To limit a stall in the middle of the stream, also set `'read_timeout'` on the Guzzle client. For a per-request setup, pass these options as `requestOptions:`:

```php
use GuzzleHttp\Client as GuzzleClient;

$options = [
    'streamingTransporter' => new GuzzleClient([
        'timeout' => 5.0,
        'stream' => true,
        'read_timeout' => 10.0,
    ]),
];
```

Plan your error handling around one detail: when the read timeout fires, the error comes from the HTTP client and not from the SDK.